BlackLine is powered by both Verity AI and Claude. Its Claude Marketplace listing says the platform brings together three ingredients: advanced AI capabilities, deep financial process expertise, and built-in controls. The stated aim of that combination, in BlackLine's wording, is "to drive greater efficiency, accuracy, and confidence across financial operations."